The install scope check is a step in the `cold-start-interview` skill of the `employment-legal` plugin (anthropics/claude-for-legal). If the working directory is inside a project rather than the user's home directory, Claude is told to warn once that the plugin may be project-scoped and able to read only files in that directory. The user confirms one of two options before proceeding: continue with project scope, moving files into the folder, or pause to reinstall user-scoped as QUICKSTART.md describes. In the home directory the check is skipped silently.